Sensitive actions are a category of Admin API request in a Claude Console organization. A request belongs to the category when it can change who has access, weaken the organization's protections, or move its data. Inviting a member, replacing the IP allowlist and activating External Storage are examples. The credential intended for these requests is an access token carrying the `org:admin` scope. That token is short-lived, so a leaked copy can do less harm.